The Agentforce ADLC plugin, listed in the Claude marketplace for the Agentforce Agent Development Life Cycle, includes seven skills. They are `agentforce-architecture-analyze`, `agentforce-bot-upgrade`, `agentforce-d360-analyze`, `agentforce-generate`, `agentforce-observe`, `agentforce-persona-generate` and `agentforce-test`. Every name begins with the prefix `agentforce-`. The skills come packaged alongside the plugin's four agents and two hooks.